**Is the follow-up request free-form as long as the token is in it?**

*I've built on the Messages API for a long time, and I'm used to adjusting parameters between calls.*

No. Resumable Messages (beta) has rules that define which request fields can change when you resume a turn, and the resumption token is checked against your request. The Claude API returns a 400 `invalid_request_error` with the code `resumption_request_changed` when a field, a beta header, the user profile or a block differs from what the token allows, or when `max_tokens` is too low.

Watch your serializer, since a change in key order can count as a difference. To recover, correct the request and send it again with the same token.